social-link-cta-review is an Agent Skill in the Social Posts Skills - Automations.app plugin, which is listed in the Claude marketplace. It looks at four things: organic post copy, link intent, destination and tracking plan. The skill assesses whether these support a clear, honest next action. CTA in the name stands for call to action.